An Admin API key is the wrong credential for taking a service account out of a workspace with `DELETE /v1/organizations/service_accounts/{service_account_id}/workspaces/{workspace_id}`. The Claude API does not accept that kind of key on this route. What it requires is an OAuth access token scoped to `org:admin`. Anyone automating this call, known as Remove Workspace From Service Account, should check both points before sending the request: the credential is an OAuth token, and its scope is `org:admin`.